Authenticating to Claude from the Python OpenAI SDK starts with swapping the OpenAI key for a Developer API key from the Claude Console:

```python
import os

from openai import OpenAI

client = OpenAI(
    api_key=os.environ.get("ANTHROPIC_API_KEY"),
    base_url="https://api.anthropic.com/v1/",
)
```

Keys that are personal or service account keys scoped to the organization must be accompanied by `anthropic-workspace-id` on each request. For applications that set or read headers themselves, the Claude API's OpenAI SDK compatibility layer, which serves this client, fully supports `authorization`.